A litigation paralegal works with Consilio on several engagements and keeps switching between a chat with Claude and the Consilio web products to look things up. She wonders whether Claude could search that material directly, without any risk of it editing records.

Aurora, a connector listed in the Claude marketplace, fits this need. It gives Claude access to a user's Consilio engagement, document and other data, so Claude can search Consilio matters, documents and more. The listing describes Aurora as read-only, which means Claude can look up and search the data through it but does not change it. To start, the paralegal opens the Aurora listing in the Claude marketplace and selects "Add to Claude". She can then ask Claude questions about her Consilio matters inside the conversation.